**`output_config={"effort": "low"}` on a `claude-haiku-5-5` call**

`output_config` with `effort` set to `"low"` can be combined with a smaller `max_tokens` when calling `claude-haiku-5-5` through the Anthropic Python SDK. The pairing suits the simple, speed-critical tasks that Haiku is meant for on the Claude API. Here the output limit is 1024 tokens:

```python
simple_response = client.messages.create(
    model="claude-haiku-5-5",
    max_tokens=1024,
    output_config={"effort": "low"},
    messages=[{"role": "user", "content": "Classify this as positive or negative"}]
)
```